A developer at a consulting company maintains a nightly export that copies the Claude Enterprise organization's chats into an internal archive through the Compliance API. Colleagues ask whether conversations from the unified Claude experience can be included, and whether documents written in Claude Docs can arrive in a format that opens in Word. Until now, people have copied those documents out by hand.

Two additions from October 8, 2026 address both requests. The Compliance API chat endpoints now also return chats from the unified Claude experience. This is in beta for Claude Enterprise organizations and works with the existing Compliance Access Key, so the export needs no new credential for it.

The Compliance API can also download Claude Docs documents as Word files, which is likewise in beta.